**I'm new to this and just found Launch Radar in Anthropic's claude-for-legal repo. I figured I could run the deploy script today and rely on next week's memo. Is that realistic?**

No, because Launch Radar is not a production-ready agent. The managed-agent template, which triages upcoming product launches for legal review, needs five steps before a team trusts it. Point it at your launch tracker. Load your risk calibration, which is the product counsel's sorting of what usually blocks a launch, usually requires work, or is usually FYI. Set the scan cadence. Run an evaluation. Finally, have the product counsel review the first few outputs against their own read of the same tickets.